On her laptop, the developer of an aquarium's feeding-schedule assistant has a tunnel token copied from the Claude Console and two files, `data/tls.crt` and `data/tls.key`. She needs them inside the cluster and cannot remember whether a colleague already made the namespace.

A manual install of MCP tunnels on Claude Platform (research preview) with the Anthropic Helm chart reads these credentials from two Secrets in the `mcp-tunnel` namespace:

```bash
kubectl create namespace mcp-tunnel --dry-run=client -o yaml | kubectl apply -f -
kubectl -n mcp-tunnel create secret generic mcp-tunnel-token \
  --from-literal=tunnel-token='eyJ...'
kubectl -n mcp-tunnel create secret generic mcp-tunnel-cert \
  --from-file=tls.crt=data/tls.crt \
  --from-file=tls.key=data/tls.key
```

The first line changes nothing when the namespace exists, so she can run it without checking. She substitutes her real token for `eyJ...` and leaves the keys `tunnel-token`, `tls.crt` and `tls.key` exactly as written, since the chart reads those names.